**Finished the "Build your first MCP server for Claude" quickstart. How do I shut down the dice server and get it out of Claude Code?**

There are two steps. Go to the terminal where `node server.mjs` is running and press `Ctrl+C` to stop the server. Then remove the entry you registered in Claude Code under the name `quickstart`, running this from the `mcp-quickstart` folder:

```bash
claude mcp remove quickstart
```

Claude Code confirms with:

```text
Removed MCP server "quickstart" from local config
```

The folder matters because `claude mcp add` saves a server for the current project folder by default, and Claude Code only sees that entry when you run from the same folder.